`coworkVmIpv6Enabled` is a setting for third-party (3P) deployments of Claude Desktop, added in v1.52386.0 (2026-09-10). It gives the Cowork workspace virtual machine (VM) an IPv6 address and route, so the agent's tools can reach IPv6-only hosts through the device's own IPv6 connectivity. The setting works on macOS and Windows and is off by default. `coworkEgressAllowedHosts` still decides which hostnames the tools may reach.